**Q: Why would anyone cap status reminders? They're one sentence long, and we're on `claude-sonnet-5-5`, so what's the harm in repeating them?**

**A:** The risk is how the model may read them. These reminders are turn-scoped system messages, a Claude API beta (`mid-conversation-system-clear-at-2026-08-21`) for instructions that end at the next user message, and they sit right behind tool results. Claude Sonnet 5.5 can take text that keeps turning up in that position for a prompt injection, meaning an instruction planted by someone other than you. So when a turn stays quiet despite being reminded, quit after the second or third attempt. Anthropic's Python example enforces this with `MAX_REMINDERS = 3`, waits five silent steps between reminders, and resets the count once Claude says something.